**Q: I'm new to the privacy-legal plugin in claude-for-legal. What do "PIA house style", "DSAR process" and "Privacy policy commitments" mean in my profile?**

These are three sections of the plugin's practice profile, each adjustable with `/privacy-legal:customize`. PIA house style describes how your privacy impact assessments are written: section order, risk scoring, stakeholder framing, and when triggers for a data protection impact assessment (DPIA) apply. DSAR process describes how data subject access requests are handled: verification, statutory timelines per regime, exemption application and template response structure. Privacy policy commitments are the commitments that your privacy notice has made, and `/policy-monitor` watches practice against them.